A redeploy and a restore both return self-hosted Claude Managed Agents to its pre-upgrade release, but they treat the database differently. A redeploy runs the old release on the migrated database and keeps every record; use it when the old release accepts that database. A restore brings back your database backup and drops everything written since the backup started; use it when the old release refuses the migrated database. The choice exists because an upgrade's migration has no reverse step.